The `/semester-handoff` memo template in Anthropic's legal-clinic plugin keeps documents and communications brief. Drafted and filed documents are listed as "Pointers, not content," one line each:

```markdown
- [Date] [Document type] — [path or file reference] — [status: filed / drafted / in review queue]
```

The communications history gets only a three-line summary in the memo. The incoming student is expected to read the full client-comms log for the case.